A task budget gives Claude a target for a whole turn, which `max_tokens` does not do. With interleaved thinking (reasoning between tool calls), a turn in the Messages API can run as a loop of several requests, one for each returned tool result. Because `max_tokens` applies to each request separately, a setting such as `max_tokens=16000` limits the output of one request and places no bound on the loop as a whole.